**An approval request that arrived before the reconnect**

A deployment bot asks an engineer to approve certain actions. Its Go process crashed just as a request came in, and after the restart the bot waits without showing any prompt.

In Claude Managed Agents (beta, `client.Beta.Sessions` in the Go SDK), a tool call whose `EvaluatedPermission` is `anthropic.BetaManagedAgentsAgentEvaluatedPermissionAsk` is paused for the client's decision. A reconnecting client must still answer paused calls. That includes any `ask` in the listed history that has no confirmation and no result, so recording history IDs only to skip them is insufficient.

For such an event, here `paused`, send the decision:

```go
_, err := client.Beta.Sessions.Events.Send(ctx, session.ID, anthropic.BetaSessionEventSendParams{
    Events: []anthropic.BetaManagedAgentsEventParamsUnion{{
        OfUserToolConfirmation: &anthropic.BetaManagedAgentsUserToolConfirmationEventParams{
            ToolUseID: paused.ID,
            Result:    anthropic.BetaManagedAgentsUserToolConfirmationEventParamsResultDeny,
        },
    }},
})
```

Use `anthropic.BetaManagedAgentsUserToolConfirmationEventParamsResultAllow` when the engineer or the bot's own rule approves. Deny when nobody is attending.